Mei manages a support desk and wrote instructions for an agent that flags tickets needing escalation. She tried the first version on last week's queue, looked only at the two tickets it got badly wrong, patched those, and considered the job finished.

Her instructions are an Agent Skill, a `SKILL.md` file the agent loads when the skill activates, and a first draft of a skill usually needs refinement. The method is to run the skill against real tasks and then feed all of the results back into the creation process, successes as well as failures. While reviewing, Mei should ask three questions. What triggered false positives, such as routine tickets that were escalated? What was missed? What could be cut from the skill? Her answers across the whole queue, not only the two bad tickets, drive the revision.